**Q: Can `ant` use a plain key like my other Claude API code does, instead of OAuth? Where would I get one, and can I swap it temporarily?**

Yes. In addition to interactive sign-in with `ant auth login`, the CLI reads an API key from the `ANTHROPIC_API_KEY` environment variable. Create the key in the Claude Console at https://platform.claude.com/keys/api-keys, then export it:

```bash
export ANTHROPIC_API_KEY=sk-ant-api03-...
```

For a temporary swap, leave the variable alone. Pass `--api-key-stdin` and pipe the other key to the command, which overrides the key for that single run. One condition to know about: a personal or service account key scoped to the organization also needs a workspace, given through `ANTHROPIC_WORKSPACE_ID` or `--workspace-id`.